A developer maintaining a Claude-powered recipe assistant dumps every test run into one text log, with scores, conversations and crashes mixed together. Before rewriting the prompt, she wants output she can compare between runs.

The `/claude-api build-eval` workflow has a default layout for this. An eval is a set of inputs, a way to run the app on each, and a way to grade each output. Its runner script writes into `.claude/hillclimb/<flow>/baseline/` when starting fresh, and each run produces:

- `results.jsonl`, holding the per-case scores.
- `traces/<id>_rep<k>.json`, holding the full transcript for a case and repetition.
- `errors.jsonl`, a sidecar for attempts that failed before producing a scorable output.

The report builder has no data without `results.jsonl`. Without traces, she cannot click through to audit how the assistant behaved on a given recipe question.